**Designing our schema for Linked billing. Is profile-to-organization one-to-many, many-to-one, or what?**

Model it as one-to-one within an app. In Linked billing, a beta feature of the Claude API, a user profile is your record for a customer. Inside a single OAuth app, a customer's Claude organization can link to just one of your profiles, and each profile can link to just one organization.

The limit is enforced at approval. Suppose a customer's organization is connected to profile A, and someone later starts the linking flow for profile B and picks that same organization. The approval is refused with `user_profile_already_linked`. Your linking code should handle that error, and your data model should avoid giving one organization two linked profiles in the same app.